How long is a Claude Managed Agents transcript kept? It persists up to the point when you delete it. A new session beginning with a fresh context by default doesn't mean that the earlier session's transcript has been removed. This behavior appears in the zero data retention (ZDR) terms, where Managed Agents is not eligible except when self-hosted under Legacy ZDR. Transcripts last this way because sessions are stateful resources.